**Editing the agent's `system` field did nothing for my live session**

*Our support bot runs on Claude Managed Agents. Halfway through a session we wanted it to take a terser tone, so I went looking for a way to update the agent's system prompt in place. Is there one?*

No. The `system` field on the agent definition sets the top-level system prompt, and it is fixed for the session's lifetime. For a mid-session change, send a `system.message` event to `POST /v1/sessions/{id}/events`. It suits a different persona, revised constraints, or context that your app fetches at runtime, and it adds to the existing prompt rather than replacing it. The agent's primary model must support the event; Claude Sonnet 5, for example, does not.